**Q: A teammate told me every query we send through the Snowflake SQL API costs at least a full minute of warehouse time. Is that how it works?**

Not for every query. The snowflake-api skill's reference in Anthropic's claude-tag-plugins repository explains that Snowflake bills per second while a warehouse is running. The 60-second minimum applies each time the warehouse starts or resumes, and an auto-resume from the suspended state counts. Queries on an already-running warehouse do not each incur that minimum. A suspended warehouse auto-resumes on the first query and auto-suspends after it has been idle. For metadata queries and small scans, the reference recommends an `XSMALL` warehouse.